A chief technology officer was redrawing her team's job descriptions. Should engineers still write most of the code, or could the software take the lead while people reviewed its output and chose the direction? She wanted to know how many peers had gone that far.

Anthropic's 2026 State of AI Agents Report found that 42% of organizations trusted AI coding agents to lead development, with humans in the loop to review code and set strategy. Enterprises were most willing, at 47%, while mid-market companies and startups and SMBs (small and mid-sized businesses) each came in at 39%. The figure describes agents leading under human oversight. The report calls this a meaningful shift in how engineering teams are structured and how code gets written.